`period[]` is an optional query parameter of the Claude API's beta List Effective Spend Limits endpoint, which supports Claude Enterprise organizations only. It narrows the report to the limit periods given, chosen from `"daily"`, `"weekly"` and `"monthly"`, with at most 3 items. Without it, the response has one row for every period for which each member resolves a spend limit. This request asks for monthly rows:

```bash
curl -G https://api.anthropic.com/v1/organizations/spend_limits/effective \
    -d 'period[]=monthly' \
    -H 'anthropic-version: 2026-10-21' \
    -H "Authorization: Bearer $ANTHROPIC_API_KEY"
```